**One Claude Code credential for all my codespaces**

*I spin up fresh GitHub codespaces constantly. How do I avoid authenticating Claude Code in every new one?*

Save a credential as a Codespaces secret. You have two options: store `ANTHROPIC_API_KEY`, or store `CLAUDE_CODE_OAUTH_TOKEN`, whose value you generate by running:

```bash
claude setup-token
```

GitHub Codespaces automatically makes your secrets available as environment variables inside the container, so the credential is present in the codespace without extra wiring on your part. This is how Claude Code authentication carries from one codespace to the next. A named volume at `~/.claude` paired with `CLAUDE_CONFIG_DIR` handles a different case: keeping state when a container is rebuilt.